Nobody on the team behind a model-railway layout assistant ever asked for a second machine. The app has one shell tool, running on the hobbyist's computer, and recently gained online lookups for track part numbers. Now Claude sometimes runs commands where the layout files don't exist.

The cause is that Claude Platform's web search and web fetch tools enable code execution automatically. Code execution runs in Anthropic's sandboxed container, so an application with a client-side shell tool ends up with two execution environments even though it never added the code execution tool to the request. Models such as `claude-opus-5-6` can sometimes use the wrong one or assume shared state.

System prompt guidance is especially important in this combination. It should state that variables, files and state do not persist between environments, that the sandbox is for general-purpose computation, and that the client shell tool is for the user's local system, files and data.